Anthropic's guide "Zero Trust for AI Agents" rules out static API keys and shared service-account passwords for agents that must prove their identity to databases, APIs and other services. It says these are among the first things an attacker with model-assisted code analysis will find, so they are no longer a legitimate entry point, not even at Foundation, its minimum viable security tier. The new baseline is short-lived, narrowly scoped tokens issued by an identity provider.